The AWS Lambda Durable Functions skill, part of the AWS Serverless plugin in the Claude plugin marketplace, enables building resilient, long-running applications that run in multiple steps. The listing names three features of such applications: automatic state persistence, saga patterns and human-in-the-loop callbacks. It is one of the plugin's three specialized skills.